# Reference card: what happens when a Claude request omits `thinking`

A Claude Messages API request doesn't have to include the `thinking` parameter, and the result of leaving it out depends on the model. Adaptive thinking means Claude determines when and how much to think. Manual extended thinking is the legacy mode, written `{"type": "enabled", "budget_tokens": N}`. Effort is the depth level set in `output_config`.

| Model | With `thinking` omitted | Control |
| --- | --- | --- |
| `claude-fable-5-2`, `claude-fable-5-1`, `claude-fable-5` | Adaptive | Can't be turned off |
| `claude-mythos-5-2`, `claude-mythos-5-1`, `claude-mythos-5` | Adaptive | Can't be turned off |
| `claude-opus-5-6`, `claude-opus-5-5` | Adaptive | Can't be turned off |
| `claude-opus-5` | Adaptive | `disabled`, at `high` effort or below |
| `claude-sonnet-5-6` | Adaptive | Can't be turned off |
| `claude-sonnet-5-5` | Adaptive | `between_tools`, at `high` effort or below, removes up-front thinking; `disabled` returns a 400 error |
| `claude-sonnet-5` | Adaptive | `disabled` |
| `claude-sonnet-4-6` | No thinking | Turn on with adaptive or manual |
| Claude Sonnet 4.5 | No thinking | Turn on with manual only |
| `claude-haiku-5-5` | Adaptive | `disabled`, at `high` effort or below |
| `claude-haiku-4-5-20251001` | No thinking | Turn on with manual only |

The values in the last column are `type` values, as in `thinking: {"type": "disabled"}`.

A family name doesn't predict the behavior. Claude Opus 5 can stop thinking, but Claude Opus 5.5 and 5.6 can't. The three Claude Sonnet 5 versions each follow a different rule, and the two Haiku models start from opposite defaults. Claude Sonnet 4.5 also has an availability limit: it is retired everywhere except Amazon Bedrock (`bedrock-runtime`).